# Claude in Chrome: what it is and who can use it

Claude in Chrome is a browser extension through which Claude reads websites, clicks on them and moves between pages alongside the person using the browser. A task can begin in the side panel in Chrome, in Claude Cowork or in Claude Code. The extension is available on paid Claude plans: Pro, Max, Ultra, Team and Enterprise. It works with all public Claude models.

## The side panel

Clicking the Claude icon in Chrome's toolbar opens the side panel, which remains on screen next to the page during browsing. Claude sees the page's contents and can read, click, type, navigate and fill in forms there. The panel fits work that comes up in the moment: summarizing or comparing open tabs, copying details from a page into a note, doc or form, or stepping through a task on a site while the user watches.

The panel has two versions, a newer one that runs as a Claude Cowork session and the earlier classic one. The plan determines when the Cowork version appears:

| Plan | When the panel runs as a Cowork session |
|---|---|
| Max, Ultra, Team | Already |
| Pro | Once the rollout reaches the user |
| Enterprise | After an owner or admin enables both Claude in Chrome and Cowork in the cloud |

Enterprise users see the classic panel until both are enabled, and should contact their admin about it.

## Risk

The extension lets Claude act directly on websites on a person's behalf. Anthropic's safety classifiers enhance it, yet it remains risky. Anthropic asks users to review the guidance titled "Use Claude in Chrome safely" before they start.